`type`, `total` and `remaining` are the three fields of `task_budget`, the object in `output_config` that configures task budgets (a Claude API beta, header `task-budgets-2026-03-13`). The value of `type` is always `"tokens"`. The number in `total` is how many tokens Claude can spend across the agentic loop, with thinking, tool calls, tool results and output included. Only `remaining` is optional: it holds the budget remainder from a prior request and equals `total` when left out.

```json
{ "type": "tokens", "total": 64000 }
```